**Two engineers read a usage report**

Priya had shipped user profile IDs on the Claude API that morning, so each end customer's requests now named a `uprof_` profile. After lunch she called the Usage and Cost Analytics API, which is in beta, with `group_by[]=user_profile_id` and showed Tomas the result.

**Priya:** There's one row, and its `user_profile_id` is `null`. Did the header get lost?

**Tomas:** Possibly, but the report can't settle it. When `null` is the only row, the report might be leaving out our profiles. Use a check that doesn't rely on it. Send `not-a-profile` as the ID and see whether a `400` comes back while a real ID succeeds, or open a request on the Logs page in the Claude Console.

**Priya:** Could it just be early?

**Tomas:** That too. Data typically appears within 4 hours and can take up to 24.

**Priya:** Then tomorrow I'll pull the whole month.

**Tomas:** Pull one recent day. A long range can time out, and it counts traffic from before we sent any IDs.

**Priya:** Once customer rows appear, is the `null` row our missed requests?

**Tomas:** Not only those. It also counts usage that isn't a request, such as code execution container time. Group by `product` as well, and ignore rows whose `product` is `null`.

**Priya:** And the research feature we run on Claude Managed Agents?

**Tomas:** Those sessions ignore the `anthropic-user-profile-id` header, so that usage isn't attributed to an end customer whatever we send. Since we serve customers with it, we need to contact our account team.